# Four misconceptions about Claude prompt caching, corrected

In the Claude Messages API, a cache breakpoint is a content block marked with `cache_control`. Developers often hold these mistaken beliefs about what the marker does.

**"Marking a block saves a checkpoint for every block before it."** It saves one entry only, a hash of the prefix that ends at the marked block. Nothing is written for earlier positions.

**"The system notices which parts of my prompt are stable and caches them."** When the hash at a breakpoint has no match, the system walks backward one block at a time and compares the hash at each position with existing entries. That walk looks for writes made by prior requests. Unchanged text with no entry at its position is passed over. Automatic caching, enabled by a top-level `cache_control` field, doesn't detect stability either. It picks the last cacheable block, so if that block is a timestamp plus user message following a static context, no request gets a hit. Such a prompt needs an explicit breakpoint on its last static block.

**"Each reusable part needs its own marker."** A single breakpoint at the end of the static content can be sufficient. Automatic prefix checking locates the longest prefix that an earlier request already wrote.

**"A turn with many parallel tool calls always loses the cache."** The backward walk covers at most 20 positions per breakpoint, but positions aren't always single blocks. On the Claude API, consecutive `tool_use` blocks collapse into one position, and consecutive `tool_result` blocks do the same. A burst of parallel calls therefore can't, on its own, push the previous request's entry out of reach.